Eight capabilities are declared before any drawing happens in the quick start for Zoom Layers API layouts found in the Immersive Experiences guide of the Zoom plugin for Claude. They are runRenderingContext, closeRenderingContext, drawParticipant, clearParticipant, drawImage, clearImage, getMeetingParticipants and onParticipantChange.

```javascript
import zoomSdk from '@zoom/appssdk';

await zoomSdk.config({
  capabilities: [
    'runRenderingContext', 'closeRenderingContext',
    'drawParticipant', 'clearParticipant',
    'drawImage', 'clearImage',
    'getMeetingParticipants', 'onParticipantChange'
  ],
  version: '0.16'
});
```

Alongside `version: '0.16'`, that array is handed to `zoomSdk.config()`, where `zoomSdk` is the object imported from the `@zoom/appssdk` package.